**Asterisks on customers' phones**

A dry cleaner's customers start asking why their pickup texts contain lines like `**Date:** Friday`. Farah, who built the app on Claude Platform, never typed those symbols.

They are Markdown, a syntax in which asterisks mark bold text and hyphens mark list items. A phone shows them as plain characters. If a prompt doesn't say the reply will go out as a text message, Claude may use that syntax. A dental reminder recorded in a Claude Academy tutorial did so, opening with `**Appointment Reminder**` and including a hyphenated list.

Farah's fix goes in the prompt: a context fact about the destination, and an output format instruction with its reason.

```
This message is sent as a text to the customer's phone.

Use plain text with no bold text or lists, because a phone shows
Markdown as plain characters.
```